A developer at an asset manager is reading through a valuation workflow to adapt it for her firm, and she wants to know which pieces it calls and in what order. In the financial-analysis plugin of Anthropic's anthropics/financial-services repository, the DCF command (`commands/dcf.md`) chains two skills. It tells Claude first to load the comps skill to build trading comps, meaning figures for comparable public companies:

```
skill: "comps-analysis"
```

It then tells Claude to load the discounted cash flow skill to construct the valuation:

```
skill: "dcf-model"
```

The order matters because the second skill's work draws on the first. The command uses peer figures from `comps-analysis`, such as the median EV/EBITDA multiple (enterprise value to earnings before interest, taxes, depreciation and amortization), to inform assumptions in the model that `dcf-model` builds.